A fourth-grade teacher wants Claude to work from the official expectations for what students should know, and she would like it to have information on how skills build over time as well. She goes looking in the Claude marketplace for an add-on that covers this ground.

The listing that matches is Learning Commons, a plugin whose stated subject is "K-12 standards, skills, and learning progressions." K-12 means kindergarten through twelfth grade, so her grade falls within that range. The three items in the description line up with her needs: the standards themselves, the skills, and the progressions along which learning develops.

She can find the plugin at claude.com/marketplace/plugins/learning-commons-knowledge-graph. The page carries an "Add to Claude" link, which opens in a new tab.